`BetaFederationRuleMatch` is the Claude API object that answers one question for a federation rule: "Does the incoming JWT qualify?" A JWT is a JSON Web Token. Every field that is populated in the object must pass for the token to qualify, and any field that is omitted is skipped. Its fields include `subject_prefix`, `claims`, `condition` and `audience`.